While drafting a newsletter item for her local library's patrons, a reference librarian describes an add-on that lets Claude work inside their web browser. Because the add-on has the browser's name in its title, her first draft calls it "Google's tool for Claude." She pauses to check whether that is accurate.

It is not. The add-on is Control Chrome, an extension in the Claude plugin marketplace, and its listing states: "This extension is not affiliated with or endorsed by Google." The word Chrome in the name identifies what the extension controls, which is Google Chrome's tabs, windows and navigation. Although Control Chrome operates the browser through Chrome's AppleScript API, that technical link does not amount to an affiliation with Google or an endorsement from it.

She rewrites the line to say that Control Chrome lets Claude interact with Google Chrome and is neither affiliated with nor endorsed by Google.